**Decision Guide: Getting Business Data into Claude for Small Business**

The Claude for Small Business plugin can receive a company's data by several paths. The right one depends on the tool that holds the data.

**Is the tool one of the plugin's partner connectors?** The plugin works with 37 of these links to outside services, including Intuit QuickBooks, PayPal, HubSpot, Shopify, Salesforce, Gusto, Square, Stripe, Xero, Canva, Docusign, Google Workspace, Microsoft 365, Slack, and Zapier. Connect it directly. The `business-pulse` skill shows what connected data supports: its one-page, cross-functional snapshot for SMB owners takes cash position from a ledger (MYOB, NetSuite, QuickBooks, Xero, or Zoho Books) and sales trend from PayPal, Square, or Stripe.

**Has nobody built an official connector for it?** Turn to the `build-connector` skill. It identifies the system, checks the Claude connector directory for an existing connector before anything else, and links the tool through Zapier when there isn't one.

**Is it an advertising platform?** The `ad-manager` skill, described as an ads consultant that becomes an ads agent, reads paid-ad performance natively through the TikTok Ads connector. For any other ad platform it relies on a `build-connector` Zapier connection.

**Is it a stack of bills?** The `ap-processor` skill, which works the bill pile end to end, accepts bills and vendor statements from the accounts payable (AP) inbox or as uploaded PDFs and phone photos. It pulls out vendor, amount, due date, and line detail.

**Are there no connectors at all?** Upload a spreadsheet or statement. Most workflows still run that way.